The webhooks feature of Claude Managed Agents has four aspects: endpoint registration, HMAC signature verification, a set of supported event types, and delivery semantics. Registration concerns the endpoint, and HMAC is the scheme by which signatures are verified. Only the supported event types are covered, and delivery follows defined semantics. Webhooks also appear in self-hosted sandboxes, which support webhook-driven wake.